**Q: Two odd things on the Models tab of my Enterprise custom role: one model is listed but won't switch on, and Haiku won't switch off. Bug?**

Both are most likely the intended behavior. Under **Model access** you turn each Claude model on or off for the role, with two limits. A model disabled at the organization level still shows up in the list, but it can't be enabled for a role until you turn it on for the whole organization in Organization settings > Models. Do that first, then return to the role and enable it. Haiku models are the other exception: they are always on and can't be disabled.